Automated Claude Code work in the cloud can be started by the clock, by another system, or by activity in a repository. A nightly, hourly, weekly, or one-time future run calls for a Schedule trigger. An on-demand start from outside uses an API trigger: the caller sends an HTTP POST, carrying a bearer token, to an endpoint that belongs to that task. Reacting to a pull request or a release is the job of a GitHub trigger. Together these are the three trigger types of cloud scheduled tasks, a research preview feature.